Two prototypes of a brewery's batch-scheduling agent sit side by side. In both, a fast model asks a stronger one for a plan. One prototype's responses contain a readable plan, and the other's contain an opaque string.

This is expected behavior of the advisor tool, a beta Messages API feature (header `advisor-tool-2026-03-01`) in which a faster executor model consults a more intelligent advisor model mid-generation. The advisor model determines the format of a successful result, and `content.type` in the `advisor_tool_result` block names it:

| `content.type` | Advice field | Advisor models |
| --- | --- | --- |
| `advisor_result` | `text`, plaintext | Claude Opus 4.8, Claude Opus 4.7, Claude Opus 4.6, Claude Sonnet 5, Claude Sonnet 4.6 |
| `advisor_redacted_result` | `encrypted_content`, encrypted | Every other advisor model |

The prototype with the opaque string uses an advisor outside those five. Its executor can still read the advice, although the brewery's application cannot.